Reviewing three unrelated files in turn takes a Claude agent longer than it needs to, as no review depends on another. Work of that shape can be split among subagents running side by side on the Claude API, with model and effort chosen separately for each. Expect that cost can rise: each one reads a context of its own, and requests that go out together do not share a prompt cache.